When a product experience is real-time and sensitive to latency, or when a larger multi-model system needs sub-agents, the model Anthropic lists for the job is Claude Haiku 5.5. The Claude Platform lineup also includes Fable 5.1, Opus 5.5 and Sonnet 5.5, and within it Anthropic labels Haiku 5.5 as the fastest and the most cost-effective.